The Swift package for calling Claude from Apple's Foundation Models framework was announced in beta on the claude.com changelog on June 9, 2026. According to that announcement, it works on five Apple operating systems, each at version 27: iOS 27, iPadOS 27, macOS 27, visionOS 27, and watchOS 27.